Choosing how long stored prompt content stays valid on the Claude API decides the upfront charge. Five minutes of validity adds 25 percent to the model's base input price (1.25x), and a single later read is enough to come out ahead. An hour of validity doubles the price (2x), so two reads are needed before it saves money. In prompt caching this charge is the cache write; for Claude Opus 5.6, at $4 base input, it comes to $5 or $8 per million tokens.